Nadia, an organization owner at a housing authority, wants to try a newer version of the case lookup service beside the existing one, which is named `caselookup`. She plans to call the trial `CaseLookup`, or perhaps `Case Lookup (new)`.

Neither name works for a second connector in Claude for Government. A connector links Claude to a Model Context Protocol (MCP) server, and its **Name** is a short identifier limited to letters a to z in either case, digits, hyphens or underscores. That rules out spaces and parentheses. Adding a connector with a name already used at the same level, even with different capital letters, replaces the existing connector, tool policy included. `CaseLookup` would therefore overwrite `caselookup`. Nadia chooses `CaseLookup-v2`, which is valid and distinct. Claude Desktop shows members the name with the capital letters that she typed.